Does crossing 200k input tokens move a fast-speed Claude request out of its usual pricing? It does not. A 300k-token codebase sent for review with `speed: "fast"` is covered in the same way as a few lines of code, because the premium is defined over the entire context window. That premium, expressed as a multiplier on standard rates, is how Claude fast mode is priced.